**Q: I'm not much of a programmer. Will I be lost in the breakouts part of Anthropic's Agent SDK workshop?**

Probably not, because the breakouts involve no code writing. In the `02-breakouts` part of the `anthropics/agent-sdk-workshop` repository, you pick a use case and build an agent for it out of pre-built components. Those components come in two kinds: tools and sub-agents. Your job is to decide which ones to combine and how to instruct the resulting agent.

Expect to write a lot of prompts and to iterate quickly. You choose components and set the system prompt in a file called `config.py`, run the agent, look at the result and adjust. The skills that matter are selecting components and writing instructions.